When a company supplies its own projections, a data pack shows them as provided and labels them clearly. Every management assumption is extracted; growth rates, margin expansion and capital requirements are documented; key drivers and sensitivities are noted; and "hockey stick" inflections calling for skepticism get a flag. This scenario is the "Management Case" defined by datapack-builder, a skill in the investment-banking plugin of the anthropics/financial-services repository.